Permission policies are the safety rails that govern server-executed tools in Claude Managed Agents, namely the prebuilt agent toolset and the MCP toolset. Custom tools fall outside them, and the developer gates those. There are three types: `always_allow` runs a call with no confirmation, `always_ask` pauses until the client sends a `user.tool_confirmation`, and `auto` has the server evaluate each call. The agent toolset defaults to `always_allow`. The MCP toolset defaults to `always_ask`, so that new MCP tools cannot run unapproved. No toolset uses `auto` unless someone sets it.